**Design note: inventorying the controls on a very large settings page**

**Goal.** An agent on `claude-sonnet-5-5` lists every control on a long admin settings page. It uses the browser use tool (`browser_toolset_20260801`) in the Messages API, and our executor runs the calls in our browser.

**Primary reader: `read_page`.** Three members read a page as text. `get_page_text` returns plain visible text and prioritizes main article content, a match for articles and documentation rather than control inventories. `find` returns elements that fit a natural-language description, which helps with spot checks. `read_page` returns the accessibility tree with element references, so it carries this task.

**Scoping.** Most controls sit below the viewport. `filter: "interactive"` covers only visible interactive elements, and an omitted `filter` covers only visible elements, so an overview needs `"all"`. A low `depth` keeps the overview short (the default is 15 and the minimum is 1):

```json
{ "filter": "all", "depth": 4 }
```

Later reads pass `ref` to cover one panel's subtree at a time.

**Output limit.** The executor cuts `read_page` output at 50,000 characters and states the cap in the text it returns. `claude-sonnet-5-5` then narrows with a `ref` or a smaller `depth`. The API describes this convention to the model without enforcing it, so the cut is our code's responsibility.

**Visual checks.** For tiny icon toggles, `screenshot` supplies a viewport `image`, and `zoom` supplies a cropped, upscaled one of a `region` expressed as `[x0, y0, x1, y1]` in viewport pixels.

**Rejected: `javascript_exec`.** It would run `text` as JavaScript in the page context and return the last expression's value as text. It is off by default and should remain off unless needed, and the readers above meet this goal.